**Q: I assumed Gumroad's CEO was an AI enthusiast from day one, given how heavily the company uses Claude. True?**

No. Sahil Lavingia, who founded and leads Gumroad, an e-commerce platform for digital creators, approached AI cautiously at first. In Anthropic's case study on Gumroad he said of AI, "I was concerned about its potential impact on creative industries." His view shifted once he discovered what Claude could do. In his words: "Seeing how Claude enhances productivity without replacing human creativity changed my perspective." He added that he then realized AI could be a powerful tool both for creators and for Gumroad's own team.